**Q: How does each helper's prompt get built in the Claude Cookbook latency multi-agent notebook?**

The `create_subagents` tool handler builds it from the arguments that the lead agent sends. In the Python notebook "Multi-agent teams under latency pressure and budgets" (September 18, 2026), the handler spawns one helper per entry in `per_helper_instructions`, up to the `MAX_HELPERS` limit on helpers running at once, and starts each one with `asyncio.create_task`. A helper's task text is:

```python
task=f"{args['base_instruction']}\n\n{brief}".strip() + time_matters
```

Three pieces appear in order. First comes `base_instruction`, which all the helpers in that call share. Next is `brief`, this helper's own entry from `per_helper_instructions`. Last is `time_matters`, which holds the sentence saying that time matters when `latency_pressure=True` and is an empty string otherwise.